Payroll runs at a staffing firm take a long time, so a TypeScript developer sketches a trick: the payroll tool will kick off the job, immediately report back that it hasn't finished, and let Claude handle timesheet questions until the numbers land.

The trick imitates async tools, a Messages API feature on Claude Platform that lets Claude keep working while a slow tool runs. It can't be rebuilt inside the SDK tool runner, the beta helper that automates the tool-calling loop. A tool function executed by the runner can't return a result saying that the tool is still running, and with the runner Claude waits for each tool's result. The runner also answers a call to the feature's wait tool with an unknown-tool error such as `Error: Tool 'wait' not found`.

For the payroll assistant, the route to async tools is a loop the developer writes directly.